`cardputer-buddy`, a skill in Anthropic's cwc-makers plugin, is meant for four jobs on a provisioned Cardputer-Adv: adding a new app, pushing a single changed `.py` file without re-flashing, watching the device's serial logs, and running a one-shot REPL command. Its description lists the triggers "add an app", "push to the cardputer", "tail the device" and "run on the device". It also names follow-up work after `/maker-setup`, the plugin's onboarding slash command, as a trigger.